File rewinding on an Anthropic Ruby SDK message thread (beta) depends on resumption, the beta ability to continue a reply that stopped early. With resumption on, the thread rewinds files for a retry. With it off, rewind them yourself, or they are sent empty. In both cases keep the files open and unchanged. Pipes can't be rewound, so read a pipe into a string first.